**Panel pattern in Claude for Manufacturing artifacts**

The panel pattern is the layout rule in `shared/artifact-style.md`, the house style guide of the Claude for Manufacturing plugin in the anthropics/claude-plugins-official repository. HTML artifact content sits in bordered panels: a `--paper-raised` card surface on the `--paper` page background, outlined with `1px solid var(--line)`, with a 4px radius and `1.5rem` of padding. Panels are spaced with `gap`, not margin. A wide table gets its own `overflow-x: auto` wrapper so that the page never scrolls sideways.

```css
.panel {
  background: var(--paper-raised);
  border: 1px solid var(--line);
  border-radius: 4px;
  padding: 1.5rem;
}
```